**Timeline: adding an unlisted tool to a close-month run**

The close-month skill in Anthropic's Small Business plugin requires a ledger and uses Gusto, PayPal, Ramp, Shopify, Square and Stripe when they are connected. This sequence traces what the skill prescribes when an owner wants the month-end flow to use some other tool.

**The request.** The owner names a tool that is neither connected nor listed. The skill does not treat its list as closed: the named connectors are "the tested paths, not a wall," and Claude is told to offer `build-connector`.

**The connection.** `build-connector` starts by checking the connector directory. If the tool cannot be connected that way, it goes through Zapier. Hand-building against a raw API is ruled out.

**Joining the flow.** With the connection in place, the tool becomes one more optional connector for close-month and is subject to the same approval gates as the others. Those gates include the owner's sign-off on the close before any forecast starts, and approval before the packet is sent to an accountant or anyone else.

**The chain.** `month-end-prep` reconciles the month, `cash-flow-snapshot` forecasts from the closed books, and `report-builder` packages the result.

**The rendered page.** Claude is told to present the merged close as an HTML artifact. Stat tiles display revenue, margin percent and the 30-day forecast midpoint, with each comparison shown as a context line. A separate panel holds the 30/60/90-day forecast, and the last element on the page is a checklist of open items.